**Worked example: a markdown prompt that uses its server's tools**

Claude Academy's example document server, written in Python for the Model Context Protocol (MCP), defines a prompt called `format`. A prompt is an instruction template that the server offers to clients. This one needs to take a document ID, get the document with the `read_doc_contents` tool, reformat it with proper markdown syntax, and save the changes back to the document.

The function below builds the text in an f-string and wraps it in a single user message. The decorator, the imports and the closing part of the prompt text are omitted.

```python
def format_document(
    doc_id: str = Field(description="Id of the document to format")
) -> list[base.Message]:
    prompt = f"""
Your goal is to reformat a document to be written with markdown syntax.

The id of the document you need to reformat is:

{doc_id}

Add in headers, bullet points, tables, etc as necessary. Feel free to add in structure.
Use the 'edit_document' tool to edit the document.
"""
    return [base.UserMessage(prompt)]
```

The last instruction names `edit_document`, one of the server's own tools. This is specialization, since the prompt is fitted to what this particular server can do. The prompt is also reusable, because several client applications can call on the same text.

Testing it in the MCP Inspector's Prompts tab with `doc_id` set to `outlook.pdf` displays the user message that would be sent to Claude. Two checks apply: `outlook.pdf` should appear where `{doc_id}` stood, and the formatting and editing instructions should all be present.